# Briefing: Status and Role-Loss Callbacks on `IMeetingBOControllerEvent`

`IMeetingBOControllerEvent` is the breakout room (BO) event interface of the Zoom Windows Meeting SDK. The breakout rooms guide in the partner-built Zoom plugin makes implementing it the first step, because role assignment callbacks arrive through it. The guide's example listener includes `meeting_service_components/meeting_breakout_rooms_interface_v2.h` and uses `ZOOM_SDK_NAMESPACE`. The guide also states that breakout rooms work under Custom UI as well as Default UI.

Besides role assignment, the interface carries two more groups of callbacks.

**Role removal.** A role is a set of breakout room capabilities with its own interface, and five callbacks report that one has been lost. None of them takes an argument.

| Callback | Member that the example sets to `nullptr` |
|---|---|
| `onLostCreatorRightsNotification` | `m_boCreator` |
| `onLostAdminRightsNotification` | `m_boAdmin` |
| `onLostAttendeeRightsNotification` | `m_boAttendee` |
| `onLostDataHelperRightsNotification` | `m_boData` |
| `onLostAssistantRightsNotification` | `m_boAssistant` |

**Room status.** Four callbacks report what is happening with the rooms:

```cpp
void onNewBroadcastMessageReceived(const zchar_t* strMsg, unsigned int nSenderID) override;
void onBOStopCountDown(unsigned int nSeconds) override;
void onHostInviteReturnToMainSession(const zchar_t* strName, IReturnToMainSessionHandler* pHandler) override;
void onBOStatusChanged(BO_STATUS eStatus) override;
```

The first delivers a broadcast message in `strMsg`. The second gives the number of seconds until the rooms close. The third fires when the host invites the user back to the main session. The fourth reports a change of status as a `BO_STATUS` value. In the example listener, each of these four handlers only prints a log line, such as "[BO] Rooms closing in " followed by the seconds.